A school district lets Claude enter timetable changes by clicking through a desktop scheduling program. After the developer upgrades to Claude Opus 5.6 on Amazon Bedrock, the old tool definition is rejected.

This is computer use, and its GA tool is `computer_toolset_20260801`, which needs no beta header. Claude Opus 5.6 and Claude Sonnet 5.6 reject the earlier tools, on Bedrock too, so the developer replaces the old definition with the toolset.

The earlier versions, `computer_20251124` and older, are beta on all five platforms: the Claude API, Claude Platform on AWS, Bedrock, Vertex AI and Microsoft Foundry. The toolset also carries over if the district changes model family, because Claude Fable 5.2 and Claude Mythos 5.2 take it wherever computer use is offered.